An internal auditor is starting fourth-quarter control testing and has two processes on his list: how the company records revenue, and how it buys from and pays suppliers. He wants the workpapers drafted so he can get to the samples.

The README of Anthropic's Finance & Accounting plugin shows an example SOX testing workflow for these two processes:

```
/sox-testing revenue-recognition 2024-Q4
/sox-testing procure-to-pay 2024-Q4
```

The first command generates revenue control testing workpapers, and the second tests procurement controls. Each names the process, then the quarter. The third step in the workflow belongs to the auditor, who reviews the sample selections and documents the test results. The plugin does not provide audit advice, and its README says qualified financial professionals should review all outputs before use in audit documentation.